**Scope of `modelPricing`: managed only**

`modelPricing`, the Claude Code key (v2.1.242 or later) for reporting spend at contracted rates, works only as a managed setting. Deploy it through server-managed settings, an MDM policy, a `managed-settings.json` file or a policy helper. Claude Code ignores it in user, project and local settings, in `--settings`, and on Windows in the user-writable HKCU registry. Under server-managed settings, each session reports costs at list price until that session's settings fetch has confirmed the setting.